# Decision guide: does the Kotlin MCP quickstart server fit your situation?

The Model Context Protocol (MCP) quickstart includes a weather server written with the MCP Kotlin SDK. Four questions tell you whether it is a suitable starting point and what you need to adjust.

**Which protocol versions do your clients support?** The Kotlin server uses MCP protocol version 2025-11-25, the version supported by the latest stable release of the Kotlin SDK.

| Client support | Can it connect? |
|---|---|
| Includes 2025-11-25 | Yes |
| Only 2026-07-28 | No |

If the client that you must serve supports nothing but 2026-07-28, this server will not work with it.

**Which JDK can you run?** The requirement is JDK 17 or higher, plus installed `java` and `gradle`. The command `java --version` verifies your Java installation.

**Which SDK version do you want?** The quickstart pins 0.16.0 and pulls it from `mavenCentral()`:

```kotlin
val mcpVersion = "0.16.0"

dependencies {
    implementation("io.modelcontextprotocol:kotlin-sdk:$mcpVersion")
}
```

To see whether a later version exists, check https://github.com/modelcontextprotocol/kotlin-sdk/releases.

**Will your server be STDIO-based or HTTP-based?** The answer decides where logs may go. The quickstart server uses STDIO, meaning that messages travel over standard input and output, so writing to stdout is forbidden. An HTTP-based Kotlin server may log to standard output, because doing so doesn't interfere with HTTP responses.

When the answers fit, you can either build the server step by step or read the finished version, which lives in the GitHub repository `modelcontextprotocol/kotlin-sdk` under `samples/weather-stdio-server`.